`JSON.parse()` in JavaScript, like `json.loads()` in Python, turns serialized JSON into values that code can compare. Claude API applications should use one of them on serialized tool inputs and never do raw string matching, because Unicode and forward-slash escaping differs between Claude model versions. Here, `serializedInput` holds a tool input as JSON text:

```javascript
const input = JSON.parse(serializedInput);
```

Comparisons then run on the fields of `input` and not on the escaped text.